**The Datadog plugin for Claude Code only searches logs, right?**

No, logs are just one of the things it covers. According to its listing in the Claude plugin marketplace on claude.com, the Datadog plugin lets you query logs, metrics, traces, dashboards and more. You make those queries through natural conversation in Claude Code, meaning you ask for what you want in ordinary language. The plugin reaches Datadog through a preconfigured Datadog MCP server. One condition applies to all of these query types: the Datadog plugin is in preview.